# The Contact Center reference in the Zoom plugin for Claude

Anthropic's knowledge-work-plugins repository on GitHub includes a partner-built Zoom plugin that helps Claude plan, build and debug Zoom integrations. One of the plugin's skills, `rest-api`, carries a reference file named `contact-center.md`. It describes itself as the authoritative endpoint inventory for the Zoom Contact Center API, and it mirrors the official OpenAPI document that Zoom's API Hub publishes for that product area.

## Where the data comes from

The reference names two addresses:

- Canonical OpenAPI JSON: https://developers.zoom.us/api-hub/contact-center/methods/endpoints.json
- Base URL: `https://api.zoom.us/v2`

The HTTP methods and endpoint paths in the file are generated from the `paths` object of the official Zoom API Hub document. Authentication details are kept in a separate file, `authentication.md`.

## What the file does not settle

Scopes, the permissions that an operation requires, are the first limit. According to the reference, scope names are defined for each operation and frequently use granular names. A developer is told to check the operation's page on API Hub for the exact scopes before implementation.

Orchestration is the second limit. The file is meant for endpoint discovery and inventory, while the skill's `../examples/` folder is the place to look for orchestration patterns. The reference warns against treating that folder as the canonical source of path names, so a path seen in an example should be confirmed in the inventory.